**Breaking gateway costs down by developer or team**

*I need the Claude apps gateway cost report split per team. Can I add up the rows afterward to get our total?*

You can split it, but be careful with the sum. On `GET /v1/organizations/analytics/cost` (gateway v2.1.317 or later), set `group_by[]` to `rbac_group_id` for a row per identity-provider group, or to `actor` for a row per developer:

```bash
curl -sS -g -G https://claude-gateway.internal.example.com/v1/organizations/analytics/cost \
  -H "x-api-key: $GATEWAY_ADMIN_WRITE_KEY" \
  --data-urlencode "starting_at=$STARTING_AT" \
  --data-urlencode "group_by[]=rbac_group_id"
```

A developer who belongs to several groups counts in each group's row, so adding the group rows counts that person's spend more than once. Amounts are in USD cents, and `starting_at` is required.